**`diligence-grid`**

`diligence-grid` is a Claude Managed Agent template from Anthropic's anthropics/claude-for-legal repository, and its matching plugin is corporate-legal. It watches a virtual data room (Box, Datasite, Intralinks, iManage) for new uploads and batch review. The agent is directed by a steering event, a message to its session, of this shape:

```
Review folder <path> against schema <schema-id>
```

It has four leaf workers, or subagents called by the orchestrator: doc-reader, extractor, normalizer and grid-writer. The `Write` tool belongs to grid-writer only.